**Q: Loop's written, returns an empty `data` array. What do I trigger to prove my Security posture sync from the Compliance API Activity Feed works?**

An attestation. Empty `data` is valid, since the feed has no Security posture activities until an attestation is made or changed. Confirm that your organization is one that has these activities, then have someone attest to a security control, meaning record a statement about one of the recommended settings or practices.

After that, keep running your read loop until it stores the new `org_security_control_attestation_updated` activity. One empty run right afterward proves nothing, because these activities can become queryable later than the feed's usual 1-minute indexing lag. Once the activity is stored, run the loop one more time and verify that it isn't stored again.